**Q: If `anthropic_beta_workspaces` reports human review as "disabled" for a Workspace, review is definitely off, right?**

Not on that value alone. In the Anthropic Terraform provider's `anthropic_beta_workspaces` data source, `items.inference_data_privacy.human_review` is the Workspace's human review setting, and its read-only `type` string is either "disabled" or "enabled". Human review is off only while two conditions hold together: the setting is `disabled`, and Anthropic's approval stands. A `type` of "disabled" shows that the first condition is met. If Anthropic's approval no longer stands, human review is not off, even though the setting says `disabled`. Terraform reads `inference_data_privacy`, the parent attribute, only if `efs-2026-10-01` is in `betas`.